Before approving something that Claude Code's auto mode blocked, base the decision on the actual command or input. The short description on the action's row is the wrong guide, since its author is Claude or the tool. In the terminal, the command or input for a highlighted row sits beneath the list, while screen reader mode puts all commands and inputs ahead of the list. Both layouts belong to the **Recently blocked** tab of `/permissions`.